# Decision guide: a free OpenRouter model or the production recommendation for Zoom RTMS

A developer who sends Zoom meeting data from RTMS to an AI model has to choose which model receives it. RTMS clients receive data from meetings, webinars and Video SDK sessions. The AI integration guide in the Zoom plugin (anthropics/knowledge-work-plugins repository) gives enough advice to work through the choice with three questions.

**Does the application need to analyze screen shares?** If it does, the free OpenRouter models that the guide names (Gemma, Qwen and DeepSeek) are the wrong fit, because the guide says they lack image support. Its solution in that case is a paid model. When screen-share analysis is optional, the other listed solution is to leave image analysis out.

**Can the application live with the remaining limitations?** Missing image support is one of three drawbacks the guide attributes to these free models. Context limits and rate limiting are the other two, and skipping image analysis does not address either of them.

**Is this a production deployment?** The guide's recommendation for production reads: "OpenRouter with `google/gemini-2.5-pro` - supports vision + XML tagging." Vision support is the ability to handle images, the capability it says the free models are missing.

| Situation | What the guide suggests |
|---|---|
| Screen shares must be analyzed | Use a paid model |
| Free model, no images needed | Skip image analysis |
| Production | OpenRouter with `google/gemini-2.5-pro` |

Teams that go with a free model supply the key in `OPENROUTER_API_KEY`, the variable that the guide labels for OpenRouter's free models.